Dmitri leads a team of advisers. He wants to leave a remark on a colleague's meeting note and another on an open task, then reword the first and withdraw the second. He asks whether that can happen from Claude.

The team works in Nevis, whose MCP connector lets holders of an active Nevis account work with the wealth management platform from Claude. Four of its tools deal with comments:

```
nevis_create_note_comment
nevis_create_task_comment
nevis_update_comment
nevis_delete_comment
```

Creation is split by what the comment is attached to: `nevis_create_note_comment` is named for notes and `nevis_create_task_comment` for tasks. Editing and removal each have a single tool in the list. For Dmitri, the reworded remark corresponds to `nevis_update_comment`, and the withdrawn one corresponds to `nevis_delete_comment`.